**I'm writing the "known limitations" paragraph of our runbook for the Compliance API Security posture reconciliation. What can it never catch?**

Write down this case: an attestation on an automatic control that the endpoint's response leaves out, and whose activity is missing from your SIEM store. The daily comparison of stored attestation activities with the endpoint's current results cannot find that missing activity.

The comparison fails there because the response offers nothing to compare against. Either it carries no sign of the attestation at all, or it shows only `status` `failed`, which looks like the status that the automatic check gives. With no stored activity on one side and no distinguishing signal on the other, no mismatch points to the gap.